The test suite for a home-energy audit product loops over every platform and model pair, checking that the agent is told how many tokens it has left. Its author generated the matrix from one model list and now suspects that it contains pairs that were never supported.

The feature under test is task budgets (beta, Messages API, `output_config.task_budget`, header `task-budgets-2026-03-13`), an advisory token allowance for an agentic loop. The number of listed models depends on the platform:

| Platform | Models listed |
| --- | --- |
| Claude API | 15 |
| Claude Models on Google Cloud (Anthropic managed) | 14 |
| Claude Models on Google Cloud (Google managed) | 14 |
| Microsoft Foundry (hosted on Anthropic) | 14 |
| Claude Platform on AWS | 11 |
| Microsoft Foundry (hosted on Azure) | 6 |

The matrix needs four distinct lists, since both Google Cloud offerings and Foundry hosted on Anthropic share one. Those counts make a quick check on each list's length.